`google_client_secret` needs extra care when it is replaced for Claude for M365 on Vertex AI direct, because a bootstrap endpoint does not update an existing Vertex AI connection. Leave the old secret enabled and return the new one from the endpoint. Warn users that logging out deletes saved Claude for Outlook conversations and writing style, then ask them to log out and sign in again. Disable the old secret after that. Anyone still holding it is logged out by the add-in when Google refuses it.